Marisa, a wedding caterer, had spent twenty messages in the Claude app working out a menu. Then she needed a careful costing across three venues and wanted Claude to work harder on that part. Her plan was to open a fresh chat with different settings and paste everything across.

She doesn't need a new chat. The model menu next to the send button controls three settings: which Claude model she is chatting with, how much effort it puts into each response, and whether it uses thinking, meaning that it works through its reasoning before answering. She can change the model, effort level or thinking setting at any point in the conversation, although some models keep thinking always on. The change applies starting with Claude's next response, so Marisa adjusts the menu first and then sends her costing question.